A valid benchmark of a Claude API message thread, which lets later calls skip re-uploading the conversation, follows four rules. Start the clock before the request is sent. Run over production's uplink, since otherwise the timing misses the upload the thread removes. Read time to first token (TTFT) over the calls after the first, with failed continues and retries counted in. Record request bytes per call alongside, because bytes vary far less than seconds.